A contract-review agent works through long documents with prompt caching enabled. Its home-made reminder logic removes last round's reminder and inserts a new one, which rewrites earlier history on every request.

Turn-scoped system messages in the Messages API let the history stay fixed. The app appends a `role: "system"` message with `clear_at: "next_user_message"` after each round's tool results and leaves previous copies untouched. They stop reaching the model once a later user message exists.

Two benefits follow from not altering earlier messages. The prompt cache continues to match. On models with preserved thinking, the thinking blocks that come later also remain valid, whereas dropping or editing a cleared message makes them fail the prefix check and can return a 400 error.

The feature is in beta on models supporting mid-conversation system messages and needs the `mid-conversation-system-clear-at-2026-08-21` header.